**Agent update as the fix for a retiring model**

The agent update is the remedy when an agent's model or advisor model (a second model it consults) is being retired in Claude Managed Agents (beta). Include the model settings you want to keep, such as `effort`, `speed`, or `inference_geo`, because an update to a new model replaces the whole `model` value and resets anything omitted. If your code pins an agent version when it creates sessions, change the pin to the new version afterward.